While debugging, a developer at a ferry timetable service zipped an entire folder of deployment files and mailed it to an outside consultant. She never opened the subfolder called `data/` and wonders whether it matters.

It does, because the folder belongs to the service's MCP tunnel in Claude Enterprise. The `data/` directory can hold the private key of the certificate authority (CA) or of the server certificate, and so can the `mcp-tunnel` Secret. Possible exposure of either container counts as a compromise, as does possible exposure of either private key on its own. The condition is that the material could have been exposed, so she doesn't need proof that someone used it. Her next move is the compromise response, in which an Owner archives the tunnel and the organization replaces it.